A CTO comparing coding tools has a spreadsheet of benchmark scores and results from a few test tasks. She plans to predict from those numbers how well her teams will do with Claude Code.

Anthropic's May 2026 article "How Claude Code works in large codebases" calls this one of the most common misconceptions about the product: the belief that its capabilities are solely defined by the model used. Teams focus on a model's benchmarks and its performance on test tasks. Anthropic argues that in practice the harness, meaning the ecosystem built around the model, determines how Claude Code performs more than the model alone. The harness consists of five extension points: CLAUDE.md files, hooks, skills, plugins and MCP servers. By Anthropic's reasoning, her forecast is incomplete until it accounts for what her teams build around the model.